**Q: My OS settings now say our gateway should be reached directly. Does that guarantee the agent in Claude Desktop on 3P skips the proxy?**

Not in every case. At session start, the app asks the OS which proxy applies to the inference endpoint, such as your gateway URL. When the OS answers with a direct connection, the agent (the Claude Code engine that runs each session) normally gets no proxy variables and connects directly.

The exception depends on history. If the OS has named an `http://` or `https://` proxy for that same endpoint at any point since Claude Desktop started, the direct answer doesn't leave the agent proxy-free. Check for this when the OS answer for your endpoint changed while Claude Desktop was running.